`build-report.mjs` and `build-report-lite.mjs`, the claude-api skill's two eval report builders, differ in how they treat artifacts. The full viewer, `build-report.mjs`, already knows how to render input PDFs and images, computer-use screenshots, generated HTML, SVG and plots, and files the model wrote; the runner only fills the attachment slot. The lite builder renders none of these. It links the trace file, and the user opens the referenced paths directly. With either builder, every attachment `ref` (its file path) is kept relative to the flow root, the `.claude/hillclimb/<flow>/` directory.